Giving up all of an agent's sessions to hold one of them still is the trade-off that faces operators of self-hosted Claude Managed Agents 0.14.0. A session that was paused individually in that release can start running again after an upgrade. If it has to stay stopped, act while you're still on the old release and pause the agent that the session belongs to.